**Delivering Claude Code CLI policy on a cloud provider**

A file, a macOS profile, and the Windows registry are the ways to get policy to Claude Code CLI users once an organization has moved from Claude Enterprise to its own cloud provider. Admins planning that migration should pick among them, because one mechanism has no effect on a cloud provider and can't carry the policy there: server-managed settings.